When reconciling one organization's requests, tokens, and estimated spend in Claude for Government, it matters which views are compared. A mismatch with the organization admin portal's **Analytics** page is possible, since that page can show different figures. A comparison with the organization's Analytics API totals lines up, provided both cover the same UTC days. The view that matches the Analytics API in this way is the tenant admin portal's **Analytics** page, which is in beta.